# Comparison: poll drafts and reply drafts in Mastodon Posts Skills - Automations.app

Two skills in the Claude marketplace plugin Mastodon Posts Skills - Automations.app have names that begin with `mastodon-community-`. One prepares polls and the other prepares replies. The plugin holds the Verified developer tier, which the marketplace applies to plugins from developers whose identity Anthropic has verified. The table follows the descriptions in the plugin's listing.

| | `mastodon-community-feedback-poll` | `mastodon-community-reply-drafts` |
|---|---|---|
| Output | Mastodon poll drafts and interpretation plans | Mastodon reply drafts |
| Intended quality | Neutral | Respectful and useful |
| Particular concerns | Instance limits, single/multiple choice semantics, self-selection bias | Preserving context, avoiding unsolicited promotion |
| Privacy | Respects participant privacy | Protects participant privacy |

Participant privacy is the concern that the two descriptions share, and both skills prepare drafts.

They differ in what else they take into account. The poll skill respects the limits of the instance, meaning the Mastodon server, and the difference in meaning between single-choice and multiple-choice polls. It also respects self-selection bias, the skew that arises when respondents decide for themselves whether to take part. Its output includes an interpretation plan alongside the poll draft.

The reply skill works on conversations that the user provides. Its drafts keep the context of the conversation and leave out promotion that nobody asked for.